A front-end developer is moving a project from embedded Zoom meetings to a fully custom video interface. She searches her new setup for the place to put the meeting number and the invitation link, and finds nothing that accepts them.

The `build-zoom-video-sdk-app` skill in the Zoom plugin for Claude, published in Anthropic's knowledge-work-plugins repository, explains the gap: the Zoom Video SDK does not use Meeting IDs, `join_url`, or the Meeting SDK join payload fields `meetingNumber` and `passWord`. The Video SDK works with video sessions, not meetings. A participant joins with a topic, a session identifier that can be any string the developer chooses, and a signature, the JWT used for authorization:

```javascript
await client.join(topic, signature, userName, password);
```

Her old `meetingNumber` and `passWord` fields have no place in this call and should be left out.